**`hook output invalid:` on an agent view row**

`hook output invalid:` appears on a row in Claude Code's agent view (`claude agents`, research preview) when a `PermissionRequest` or `PreToolUse` hook returns output Claude Code can't validate for the call the background session is asking about. The row shows the hook event, that phrase, and the validation error, placed before the pending request's text. If the hook fails in another way, the row says the hook failed. In both cases the session still waits on the same request.